To record which data a hillclimb eval report on Claude Platform was built from, an adapter can pair each relative path with its file sha, sort the pairs and compute a sha256 over them. The result is stored as `content_sha`. Together with the data directory's relative path (`path`), a file count (`n_files`) and an ISO 8601 timestamp (`generated_at`), it forms the optional `source` object of `state.json`, displayed in `report.html` as a grey header bar.